# Worked example: finding an archived federation rule for one issuer

An administrator remembers a federation rule named `prod-deploy-pipeline` and wants to learn when it was archived and which actor archived it. The Claude API endpoint for the job is `GET /v1/organizations/federation_rules`, which lists the organization's federation rules and needs an `org:admin` OAuth access token (Admin API keys are not accepted).

A call with no parameters would miss the rule, because archived rules are excluded while `include_archived` keeps its default of false. The administrator therefore sets `include_archived=true`. She also knows which federation issuer the rule references, so she adds the optional string parameter `issuer_id`, which narrows the list to rules referencing that issuer.

```bash
curl -s -G https://api.anthropic.com/v1/organizations/federation_rules \
    -H "Authorization: Bearer $ORG_ADMIN_TOKEN" \
    -d include_archived=true \
    --data-urlencode "issuer_id=$ISSUER_ID" \
  | jq '.data[] | select(.name == "prod-deploy-pipeline")
        | {id, type, issuer_name, archived_at, archived_by_actor_id}'
```

If the rule is not on this first page of results, she repeats the call with `page` set to the response's `next_page`.

The `jq` filter picks fields seen in a sample response, where a rule's `id` begins with `fdrl_` (for instance `fdrl_01SDCCSbTxrXDpWc1phhtcfK`) and its `type` is `"federation_rule"`. Her question is answered by `archived_at` and `archived_by_actor_id`. For the rule's earlier history she can add `created_at`, `created_by_actor_id`, `updated_at` and `updated_by_actor_id`. The workspace fields in the same sample are `applies_to_all_workspaces`, `workspace_id` and `workspace_ids`, and she could also pull `description`, `issuer_id`, `oauth_scope`, `token_lifetime_seconds`, `attributes`, `match` or `target`.